**Decision guide: what to do with each Message Batch result**

Use this guide when handling results from the Claude Message Batches API, after a batch of asynchronous Messages requests has ended. Each result has a type, and the questions below cover `errored` and `succeeded`.

**Is the type `errored`?** No message was created and the request carries no charge. Causes include invalid requests and internal server errors. Details are in `result.error`, which follows the API's standard error shape. For a `result` object streamed by the Anthropic Python SDK, read `result.result.error.error.type`, then choose:

- If it is `invalid_request_error`, change the request body before you resubmit.
- If it is anything else, such as a server error, retry the request directly with no edits.

**Is the type `succeeded`?** The result includes a message. Two further questions apply, depending on the features the request used.

- *Did the request use structured outputs?* Look at the stop reason before relying on the content. A mismatch with your schema is rare but possible, and on models later than Claude 5.5 a stop reason can flag it.
- *Did the request use Resumable Messages?* The result may be a paused turn. Check for the pause and resume without delay, as the resumption token that continues the turn can expire shortly after the batch has ended.

A request that used both features needs both checks.